**Fix the request before rebuilding the thread**

The standard response to `thread_not_found` on a Claude API message thread (beta header `message-threads-2026-08-12`) is a replay of the whole conversation, but a replay can cost you earlier thinking blocks. One cause allows a cheaper repair. If a bug made a turn's user profile value differ from the create request, whether newly added, altered or missing, correct it and send the turn again. The value in question, required to be the same everywhere or absent everywhere, is the `passthrough` user profile ID.